Clients of a small web studio struggle to choose between page layouts from a two-word button alone. The designer wants each choice to carry an explanation and a sample of the result.

The options of the `AskUserQuestion` tool in the Claude Agent SDK for Python have fields for this. `AskUserQuestion` is the built-in tool that asks the user clarifying questions during execution, and each question offers 2 to 4 options. An option has a `label`, its display text of 1 to 5 words, and a `description` that explains what the option means. It may also have a `preview`, whose content is rendered when the option is focused. Since `preview` is optional, the studio's interface has to handle options that lack one.

```python
{
    "label": "Two columns",
    "description": "Navigation on the left, articles on the right",
    "preview": "Menu | Article",
}
```